**Troubleshooting: key and signature problems in a custom transparency log verifier**

These entries concern verifiers you maintain yourself for the Access Transparency transparency log (beta, Anthropic Compliance API). A checkpoint is the log's signed statement of size and root hash, and the keys come from the `log_keys` array of `GET /v1/compliance/transparency_log/keys`.

**Symptom: loading the key set fails on one entry.** Look at that entry's `algorithm`. The base64 portion of `verifier_key` starts with a type identifier that differs by algorithm: `0x02` for `ecdsa_p256_sha256`, but `0xff` plus the text `axt.anthropic.com/ml-dsa-65` for `ml_dsa_65`. The DER-encoded public key follows the identifier. Tooling with ECDSA note-key support, for example the Go `github.com/transparency-dev/formats` module, accepts the ECDSA string. Skip keys whose algorithm your verifier does not support.

**Symptom: one algorithm verifies and the other does not.** Confirm the input to each check. The note body is every byte before the checkpoint's blank line. An `ecdsa_p256_sha256` signature is ASN.1 DER ECDSA P-256 over the SHA-256 of that body. An `ml_dsa_65` signature is ML-DSA-65 (FIPS 204) over the body, and its context string is empty.

**Symptom: no signature on a new checkpoint matches a stored key.** A rotation may have happened. Rotation is a cutover, after which the new key signs in place of the old one. A verifier with a locally held key set should read the keys endpoint again whenever it meets an unknown `key_hash`, the 4-byte selector that precedes each signature. Fetching the set on every run is the other option.

**Symptom: an old saved checkpoint stops verifying after a key refresh.** Check whether the refresh code kept only the newest key. In a planned rotation the earlier keys stay listed, so checkpoints saved beforehand keep verifying.